**`--transform`, `-r` and their counterparts for errors**

`--transform` accepts a GJSON path, an expression for selecting parts of JSON, and `ant`, the Claude API's command-line tool, uses it to filter or reshape the response before printing. `-r`, long form `--raw-output`, prints string results with no surrounding quotes, as `jq -r` does. Error responses have their own pair: `--transform-error` behaves like `--transform` and `--format-error` behaves like `--format`.

```bash
ant models retrieve --model-id claude-opus-5-6 --transform type -r
```

This prints `model`, unquoted.